Giving Claude Code optimal project context depends on the CLAUDE.md files in a repository, and those files can be checked and repaired systematically. One way is to scan the codebase for every CLAUDE.md, judge each against templates, produce a quality report and follow it with targeted edits. That sequence is what the claude-md-improver skill carries out. It ships with the CLAUDE.md Management plugin (`plugins/claude-md-management`), which is published in the anthropics/claude-plugins-official repository on GitHub.